**My support bot sends Claude a notes file, a PDF manual and a custom list together, and I've been inferring the source from the citation type. Good enough?**

Use the fields meant for this instead. Every Claude API citation includes `document_index` and `document_title`, which tell the sources apart. The type only reflects the format, so it cannot separate two PDFs. One response can mix sources freely, for example:

- `document_index` 0, "Example Document": plain text, cited with `char_location`
- `document_index` 1, "PDF Document": a PDF, cited with `page_location`
- `document_index` 2, "Custom Content Document": your own text blocks, cited with `content_block_location`

Look up the document by `document_index`, show `document_title` to the user, and use `type` to choose which location fields to read.